# How to get a Claude Code mod's agent registered across reloads

A Claude Code mod registers an agent by calling `$.agent.register` from its hooks module. A reload loads a fresh copy of that module, which can make a registration fail. Follow these steps when the agent is missing.

1. **Look for the refusal.** It starts with the mod's name:

   ```
   first-mod: $.agent.register refused: the hooks module that made the call is no longer loaded (it was reloaded or removed)
   ```

   The mod was reloaded or unloaded before the call, and the call came from code still running in the old copy, such as a hook that hadn't returned yet. No agent was registered.

2. **Expect a skipped hook.** A hook that doesn't catch this rejection fails, and Claude Code skips it.

3. **Move the call.** Make the `$.agent.register` call in the mod's `session.start` hook. Since that hook runs again in each fresh copy after a reload, the agent gets registered from the copy that remains loaded.

4. **Check what is loaded if your edit fails.** Saving the change may produce `reload failed: <reason>`, which doesn't say whether any version is still running. Run `/plugin` at the Claude Code prompt and find the `mods active` line. A narrow terminal can cut names off that line, so widen the window if needed.

5. **Read the result.** Finding the mod's name on the `mods active` line means its last working version is still loaded, and that version predates your edit. If the name is missing, or the line isn't there at all, no version of the mod is loaded. In both cases, fix what the reason names and save again.